"The JSON is cut off" is a structured outputs troubleshooting entry for the Claude API, and three of its notes describe only models later than Claude 5.5. They cover leaving room for twice the output, output that the response doesn't return, and stopping before the limit. Those notes don't describe Claude Mythos Preview or models with a version number of 5.5 or lower.